**One conversation, more than one level of effort**

Some conversations with Claude Sonnet 5.6 call for a different effort level in later turns than in early ones. The feature for changing it midway is per-message effort, in beta on supported platforms. Deciding which levels to use takes measurement, since a level familiar from another model may lead Claude Sonnet 5.6 to think a different amount. Test a few levels on the application's real tasks and weigh the results against what each one costs.